# Code review: a `claude` wrapper function for WSL1

**Change under review.** A developer who runs Claude Code in WSL on Windows proposes this addition to `~/.bashrc` inside the distribution:

```bash
claude() {
  /lib64/ld-linux-x86-64.so.2 "$(readlink -f "$HOME/.local/bin/claude")" "$@"
}
```

**Comment 1: the problem it solves.** This function is the right workaround when `claude` fails with `cannot execute binary file: Exec format error`. That message in WSL means the distribution is on WSL1 and has hit a known regression in the native binary, tracked in issue #38788 of `anthropics/claude-code`. The binary's program headers changed in a way that the WSL1 loader can't handle, so the function starts the binary through the dynamic linker instead.

**Comment 2: consider the cleaner fix.** Is staying on WSL1 a requirement? If it is not, converting the distribution to WSL2 from PowerShell is the cleanest solution:

```powershell
wsl --set-version <DistroName> 2
```

**Comment 3: path and activation.** Replace the path if your home directory differs. After saving the file, run `source ~/.bashrc` and retry `claude`.

**Comment 4: a similar-looking error.** The name `ld-linux-x86-64.so.2` also shows up in a separate Linux failure that can follow installation:

```text
Error loading shared library ld-linux-x86-64.so.2: No such file or directory
```

That message, like its counterpart naming `ld-linux-aarch64.so.1`, suggests that the installer downloaded the wrong binary variant for the system's C library, musl instead of glibc or the reverse. It is a different problem from the WSL1 regression that this function addresses.